Ten percent of the 2.2 million domestic workers in the U.S., reached within the next 36 months, was the adoption goal that the National Domestic Workers Alliance described to Anthropic. Growing toward that number was the organization's immediate focus, according to Alistair Stephenson, its Chief Strategy and Impact Officer. He was answering a question about what came next for Ask Aya, the Claude-based AI support tool for nannies, house cleaners, and home care workers.